# Hearing "Artifact panel" with a screen reader in Claude

When a screen reader announces "Artifact panel" along with an artifact's title, focus has left the artifact's content and reached the panel beside the Claude conversation. The panel is still open at that point. The key that gets you there is Escape, pressed repeatedly: open menus, pop-ups, or dialogs close first, then you leave the comment box, slide text box, or similar item you were in. This applies to new artifacts opened from a conversation, not to legacy ones with view-code, copy, or download controls.